Samuel manages the marketing team's tooling at a furniture retailer. He is fine with copywriters letting the Claude Office add-in apply edits automatically, but he noticed a button on approval cards that turns off every permission check, and he wants it gone.

That button is "Dangerously always allow", and it switches a user to the "Skip all permissions" mode. This entry in the manifest's `disabled_features` list removes it, so users can't make that switch:

```bash
disabled_features='permission_mode.dangerously_always_allow'
```

Anyone already in "Skip all permissions" is moved to "Accept all edits", which suits Samuel. The destination changes if `permission_mode.accept_all_edits` is also listed, in which case those users are moved to "Ask before edits":

```bash
disabled_features='permission_mode.accept_all_edits,permission_mode.dangerously_always_allow'
```